Someone who wants to create and operate phone-based voice agents by describing them to Claude needs Claude to be able to act inside their account on Vapi, a voice AI agent platform. A connector in the Claude marketplace provides that access. It covers three kinds of work on the agents: building them, testing them and managing them. The connector is named Vapi MCP.